**What if the chat ends while the background summary is still running?**

*My Python loop exits and sometimes the compaction request hasn't come back yet. Just drop it?*

Wait for it and apply it. With background compaction (beta on the Claude API), a summary still in flight would otherwise be lost before you save or resume the conversation. After the loop, call `pending.result()` on the future and do the usual swap. `sent` is the number of messages the request held, and `executor` is the `ThreadPoolExecutor` that ran it:

```python
if pending is not None:
    summary = pending.result()
    if summary.stop_reason == "compaction":
        history[:sent] = [{"role": "assistant", "content": summary.content}]
executor.shutdown()
```